**Q: We keep delaying our staff invites to Claude because nobody has written down the data rules or allowed uses. Is it right that other nonprofits get stuck at the same point?**

By Anthropic's account, yes. In its description of the on-demand webinar "Claude for Nonprofits: An Admin's Guide to Data Handling and AI Policy," Anthropic says that many teams hold off inviting staff until someone writes down two things: how Claude handles their data, and what staff may use it for. The session covers both. It gives written answers on data handling and presents a one-page AI use policy template for the question of permitted uses.